**Q: I was told every External Storage ID starts with `estrg_`. We use Claude Platform on AWS with an AWS bucket, and I can't find an ID like that. What am I missing?**

The `estrg_` prefix is the usual form, but your setup is the exception. Through Claude Platform on AWS, External Storage whose `provider_config.type` is `aws` is identified by its bucket ARN in place of an `estrg_` ID. The shape is:

```
arn:<partition>:s3:::<bucket_name>
```

Fill `<partition>` with the partition of the region your bucket is in, and `<bucket_name>` with the bucket's name. Both conditions have to hold: access through Claude Platform on AWS and provider type `aws`. Use the ARN as the `external_storage_id` path parameter of the beta Activate External Storage method.